**Questions and answers: threads in Claude Managed Agents multiagent sessions**

A thread in Claude Managed Agents (beta) is a context-isolated event stream within a session. Subagents, dynamic workflow runs and the advisor (a model the primary thread consults mid-turn) all use threads, under different rules.

*Do advisor consultations count toward the 25-child-thread limit?*
No. Threads spawned for the advisor are exempt from that limit.

*How is a consultation charged?*
At the rates of the advisor model. Its tokens are reported in the usage of the advisor thread and are included in the totals for the session.

*Should I set up prompt caching for the advisor?*
There is nothing to set. Advisor-side caching is automatic.

*Must my client open a stream for every subagent to catch approval requests?*
The session stream is sufficient. When a subagent's tool call waits for approval (`always_ask`, or `auto` with no determination) or needs a custom tool result, the request is cross-posted to the primary thread. Its `session_thread_id` tells you where it originated.

*Do the threads of a dynamic workflow run behave the same way?*
Their tool calls are cross-posted to the primary thread too. Reply when each event comes in; do not wait for an idle with `requires_action`.

*How do I tell an advisor thread from the rest?*
Look at the session's thread list. An advisor thread's `agent` is `{"type": "advisor", "model": ...}` with the model you configured, and its `parent_thread_id` is the primary thread.